**`client.beta.deployment_runs` (Anthropic Python SDK, beta)**

`client.beta.deployment_runs` is the beta resource for reading deployment runs, and it lists two methods. `retrieve(deployment_run_id)` sends GET /v1/deployment_runs/{deployment_run_id} and returns one `BetaManagedAgentsDeploymentRun`. `list(**params)` sends GET /v1/deployment_runs and returns `SyncPageCursor[BetaManagedAgentsDeploymentRun]`. In the code below, `client` is an SDK client instance and `params` is a dictionary of keyword arguments.

```python
run = client.beta.deployment_runs.retrieve(deployment_run_id)
runs = client.beta.deployment_runs.list(**params)
```